**Anthropic, Cloudflare and you: who supplies and who runs each part of an MCP tunnel**

Three parties appear in an MCP tunnel on Claude Platform, and the supplier of a component is not always its operator. The feature is in research preview and is available by access request. It connects Anthropic's back end to MCP servers in your private network.

| Part | Comes from | Runs where |
| --- | --- | --- |
| cloudflared | Cloudflare (open source) | A container in your network |
| Proxy | Anthropic | A container in your network |
| Edge servers and underlying network | Cloudflare | Operated by Cloudflare |
| The tunnel over those servers | Anthropic | Provisioned and controlled by Anthropic |

The last two rows explain why the alias "Anthropic-operated tunnel edge" refers to Cloudflare machines. The tunnel edge is the group of Cloudflare edge servers at `198.41.192.0/19` and `2606:4700:a0::/44`, reached on port 7844 by both TCP and UDP. Cloudflare keeps that network running, while the tunnel on top of it belongs under Anthropic's control.

cloudflared is the reverse arrangement: Cloudflare writes it and you run it. It initiates the outbound-only connections to the edge and relays encrypted traffic between the edge and the proxy. You may see it called the outbound connector or the tunnel connector, and it is unrelated to a Managed Agent.

Neither Cloudflare-supplied part can read MCP payloads. Inner TLS, a TLS session between Anthropic's back end and your proxy, passes through the edge and cloudflared as ciphertext and terminates at the proxy. That makes the proxy the earliest point in your network at which a request's contents can be read.